**A new laptop that won't trust the git host**

On his first day with a fresh machine, Marcus, a mobile developer, adds his studio's plugin catalog over SSH. The clone stops with `SSH host key is not in your known_hosts file`. He has never connected to that host from this laptop.

Claude Code behaves this way by design when it adds a plugin marketplace, which is a catalog it installs plugins from. It clones with `StrictHostKeyChecking=yes`, so a host whose key hasn't been accepted yet gets refused instead of being trusted automatically. The error comes with a hint in the form `ssh -T git@<host>`.

Marcus needs to connect once from his own terminal and accept the fingerprint. For GitHub, the command is:

```shell
ssh -T git@github.com
```

After accepting, he runs the marketplace add again in Claude Code.